**Q: I'm a foreign-trained attorney preparing for a US bar, so "1L, 2L, 3L, LLM" doesn't describe me. Can Anthropic's law-student plugin handle that?**

It can. The `/law-student:cold-start-interview` skill in claude-for-legal names your case, along with non-US law schools, JD/LLM hybrids, dual degrees, part-time evening programs, self-study for a non-UBE state, visiting scholars and PhD candidates auditing courses. Say that the standard options don't fit. The skill then has Claude ask you to describe in your own words what you're studying, your schedule and what's coming up. Claude skips or adapts questions that don't apply, builds the profile from your description, and flags which template fields were filled, adapted or left empty. The skill's reasoning: "A profile built from a forced fit is worse than a sparse profile built from what's actually true."